During a three-hour debugging session, site reliability engineer Ingrid spins her mouse wheel far back to reread her first instructions to Claude Code. Afterwards she has to wheel all the way down again to catch up with new output.

With fullscreen rendering enabled, Claude Code offers the `Scroll` keybinding context, which handles conversation scrolling and text selection. Ctrl+Home runs `scroll:top` and jumps to the start of the conversation. Ctrl+End runs `scroll:bottom`, which jumps to the latest message and re-enables auto-follow. Those two keys replace both of Ingrid's long trips.

The wheel itself is part of the same context. Mouse wheel scrolling triggers `scroll:lineUp`, bound by default to `wheelup`, and `scroll:lineDown`, bound to `wheeldown`, each moving one line. These actions are available when fullscreen rendering is enabled, so Ingrid checks that first if the shortcuts do not respond.